**Q: What has to be in every differentiated social studies lesson from `k12-lesson-differentiation`, and where does each piece go?**

A: Rule R5 of the Anthropic skill's social studies reference, titled required pedagogical infrastructure, demands four elements in every differentiated lesson. The formative check, a prompt that gauges readiness, appears in the teacher plan and the per-level worksheet. The anchor activity, a task for early finishers, appears in the teacher plan and all three worksheets. Flexible-grouping language, which keeps tier assignments revisable, belongs in the teacher plan. Per-level misconception notes, covering common errors at each level, also belong in the teacher plan.